**Setting up a Slack channel directly on a restricted runner pool**

Imagine one request that sets up a Slack channel for Claude Tag and names, in `environment_id`, a self-hosted runner pool limited to some members. The restricted pool rules refuse it. Code that watches only for `runner_pool_restricted` misses this case, because a refusal on a request that also set the channel up uses a different `error_code`. In the beta Claude Tag API for Claude Enterprise organizations, that value is `slack_channel_set_up_settings_refused`.